A solutions engineer is joining a meeting with someone new on the buying side. She needs to know whether this person controls the budget, tests the product or mostly decides who gets access to others.

Common Room's Spark answers that, and the Common Room plugin's contact-research skill reads it through the `sparkSummary` Contact property when it is available. Spark gives a contact's professional background, influence signals and a persona, which is one of five: Champion, Economic Buyer, Technical Evaluator, End User or Gatekeeper. If she also asks how the person's engagement has changed over time, the skill has Claude request `recentSparkSummaries` in addition to `sparkSummary`.